**Match statistics without a second validation step**

After each amateur football game, a league app sends the referee's notes to Claude and stores goals, cards and substitutions. The Python developer plans three steps: call the API, decode the text, then compare each field with the expected layout by hand.

The recommended route to JSON outputs, the structured outputs feature that holds Claude's response to a schema, is `client.messages.parse()`. It automatically validates the response against the schema, which removes the hand-written comparison.

Code that calls `messages.create()` directly can still use the feature. There the schema goes in the request as:

```
output_config: {format: {...}}
```

With either method, the app should check `stop_reason`. In Python and TypeScript, `messages.parse()` raises an error on cut-short JSON, and `parsed_output` is null when `content` is empty, so the league app needs to handle both cases.